Platform availability for Claude API version `2026-10-21` (sent in the `anthropic-version` header) was announced for the Claude API, Claude Platform on AWS, Claude Models on Google Cloud (Anthropic managed), Claude Models on Google Cloud (Google managed), and Microsoft Foundry. Amazon Bedrock came with a model condition: the version is available there for Claude 4.7 and later models. Earlier Claude models on Bedrock should stay on the API version already in use.